**Wrong host: a cause of a stuck Pending status in Claude**

A TXT record added at the wrong host, such as `www.yourdomain.com` or some other subdomain instead of the root `yourdomain.com`, can leave a domain Pending during verification for Claude single sign-on (SSO). Incomplete propagation is the other possible reason the record is not visible. When the status has not changed after DNS propagation, query the root domain's TXT records and look for one that starts with `anthropic-domain-verification-`. A lookup tool such as DNSChecker does this.